An IT administrator, Helen, is asked by her developers to get them ready to query their code through Claude. Her first question is what has to be in place, and whether she must generate and hand out a secret key.

For the Graphify plugin in the Claude Marketplace, three things are required: a Graphify account, access to an indexed workspace, and a repository that is ready to query. An account alone is not enough, because the user also needs the workspace access and a repository in a queryable state.

Helen has no key to distribute. The connection is made through OAuth, a sign-in based authorization method, and no API key is needed. If her developers also want Graphify's memory features for saved decisions and notes, those depend on the workspace plan.